Photos are the sticking point for a secondhand furniture seller's listing agent. Claude fills in titles and prices on a marketplace site but never asks to attach an image, so the owner's developer considers switching on every optional ability at once.

Claude's browser use tool (`browser_toolset_20260801`) leaves four member tools off by default: `javascript_exec`, `file_upload`, `read_console` and `read_network`. Turn one on only when the executor, the application code that performs browser actions, implements it and the task needs it. Here that means `file_upload` alone, enabled through `configs` once the executor supports it.

`javascript_exec` calls for extra care: it runs with the page's full privileges, so it belongs only in sessions that hold no credentials. The tool runs on Claude Opus 4.8 and later, Sonnet 5 and later, Haiku 5.5, and Fable and Mythos models, not in Managed Agents.